**Do follow-up messages need an @-mention?**

A follow-up to a running task can be an ordinary Slack reply with no tag in it, on one condition: you post it in the thread where Claude is already working. For example, after Claude picks up a bug fix in a thread, you can answer there with new instructions and leave out `@Claude`. This in-thread reply is the way to steer Claude Tag in the middle of a task.